Option values for a Claude Code plugin can be supplied at install time. For options that the manifest declares under `userConfig`, give a plain key and value. For a setting that a bundled MCP server (a bundle file shipped inside the plugin) declares in its own `user_config`, write the key as `<server>.<key>`, which works in Claude Code v2.1.285 or later. Both go through the `--config` flag of `claude plugin install`, one flag per option.

```bash
claude plugin install <plugin> --config <server>.<key>=<value>
```